Each morning, Eun-ji Ismail writes a newsletter about cryptocurrency. Before drafting, she copies follower reactions, mood readings and prices from several browser tabs into her conversation with Claude. She wants those figures to arrive in her working session without the pasting, and she wants them current.

The LunarCrush plugin in the Claude marketplace describes itself as doing this. Its listing names four things that it streams directly into AI workflows: real-time social metrics, sentiment analysis, trending topics and market data. For Eun-ji, the social metrics and sentiment analysis correspond to the reactions and mood she has been collecting by hand, trending topics show what is being discussed, and market data covers the market side. These are the listing's claims about the plugin. She adds it from the LunarCrush marketplace page by following "Add to Claude".